A team lead, Samir, is tired of colleagues arguing from impressions about whether Claude Opus or Sonnet suits their work. A small trial on real tasks can settle it.

He picks two recent tasks, one bounded and one long multi-step job, and runs both on Opus and on Sonnet. Before running anything, he decides what a good result looks like. Both models get the same prompt and files, in a new chat, at the default effort (the setting for how hard the model works). He continues until the result is one he would use, counting the follow-up turns and retries, then compares one task at a time. If the turns are about equal, either model suits that work and he keeps his usual one. If one model needed fewer turns or found something that matters, he uses it for that kind of work.